Priya leads a small web team whose day happens in Slack. She keeps watching engineers copy a thread's details by hand into a separate coding tool, and she wonders whether an AI coding assistant could pick up work straight from the chat. On December 8, 2025, Anthropic introduced that option: the ability to delegate tasks to Claude Code directly from Slack. Its stated purpose was to make it easy to move context from Slack conversations into coding sessions. At launch it was in beta as a research preview, which Priya should bear in mind before building her team's routine around it. In practice, someone mentions @Claude in Slack with a coding task, and a Claude Code session is created using recent messages from the channel and thread as context.